Lena counts the kinds of questions her colleagues ask Claude. Her team turned off the logging of Claude's answers, yet some "questions" from older laptops are long reports that nobody typed.

These are probably results from background agents, which Claude runs in the background of a conversation. When one finishes, Claude Code passes its final response back to the conversation as a prompt, so it shows up in the OpenTelemetry export of Claude Desktop on third-party (3P) as a `user_prompt` event.

With `OTEL_LOG_ASSISTANT_RESPONSES` set to `0` in Claude Code's managed settings, that event holds `<REDACTED>` in place of the text. When traces (beta) are on, the prompt's trace span is redacted too. Before Claude Desktop 5.11492.5, however, the collector can receive the text both in the event and on the span. Lena's fix is to have the older laptops updated to 5.11492.5 or later.